The `model-check` command in the anthropics/claude-cookbooks repository points Claude to a specific page for unclear cases. An older model in a pull request is either superseded (still served, with a newer model in the same family) or retired or deprecated. When Claude is unsure which bucket a model belongs in, the command says to check https://platform.claude.com/docs/en/about-claude/model-deprecations.md.